Document Q&A sometimes involves more reading than one context window should carry. A Claude Managed Agents (beta) agent that takes questions singly can pass that reading to copies of itself and then write the answer. Its `multiagent_20261001` block, a type that Amazon Bedrock does not accept, lists the delegates on a roster under `subagents` and sets `workflows` to `{"type": "disabled"}`, so no background multi-agent runs start. A request for a team of specialists or helpers is configured the other way, with `workflows` enabled, except where the user has ruled workflows out or asked for low cost.